Someone who keeps data in ClickHouse Cloud may want to ask questions about it in ordinary conversation and look around what is stored there. Claude can be connected to ClickHouse Cloud databases for that purpose, so that querying and exploring happen in a dialogue with Claude. The integration that provides this link appears in the Claude marketplace under the name ClickHouse, and it is the ClickHouse connector for Claude.